"Loop engineering: Getting started with loops," a Claude Code article by Delba de Oliveira and Michael Segner dated June 30, 2026, closes its advice on token usage with a statement about cost: "Your model and effort level choices are among the biggest levers on what a loop costs." A loop, in the Claude Code team's definition, is an agent repeating cycles of work until a stop condition is met.